**Q: I'm new to this. If Lokalise uses several AI models, how does it decide whose translation to use?**

That is the job of Lokalise's AI orchestration platform. It compares translations from multiple large language models and selects the best one. According to the Lokalise case study on claude.com, the selection is based on factors like the language pair, the content type and any additional context provided. A language pair is the combination of source and target languages, such as English to Portuguese. Lokalise, a localization platform for global software teams, integrated Claude 3.5 Sonnet into this orchestration platform, and Claude is one of five engines that Lokalise selected.